**Q: How do I move an existing workspace from `anthropic_workspace` to `anthropic_beta_workspace`?**

With the Anthropic Terraform provider, the move has two parts: Terraform lets go of the old address without destroying the workspace, then picks the workspace up at the new address. In your configuration, add a `removed` block for the old `anthropic_workspace` address and give it `lifecycle { destroy = false }`. Add an `import` block for the new `anthropic_beta_workspace` address alongside it.

On Terraform versions before 1.7, do the same thing from the command line: run `terraform state rm` on the old address, then `terraform import` on the new one.